**How the On-Call Kit's Mine phase opens and closes**

The Mine phase of Anthropic's On-Call Kit (anthropics/oncall-kit), which drafts playbooks from past incidents, opens with a scope-consent message that states exactly which sources Claude will read; exclusions are honored. It ends with the team's failure classes, playbook drafts tagged with provenance, a seeded `lessons.md`, an alert-coverage report, and any routing conflicts or bus-factor findings. A provenance tag says how many incidents support a claim, for example `(seen 2×, unverified)`. Everything delivered is a proposal, and nothing is installed.